A backend developer with full Claude Tag management permission wants Claude to call her team's services through a proxy. Out of habit she pastes the full URL she uses for testing, `https://gateway.example.com:8443/api/`, and the form objects.

Claude Tag's **Federated agent access** page takes a gateway address as an HTTPS host only. The address field tells her: "Enter only the host, like https://gateway.example.com, with no path, port or trailing slash." Her entry has all three: the port `:8443`, the path `/api` and a slash at the end. The domain name must also have at least two labels, so a single-word name such as `https://gateway` isn't accepted either.

In the **Connect a gateway** dialog she enters the public address the gateway answers on:

```
https://gateway.example.com
```

An authorization server's token endpoint follows a different rule and may include a path.